A camping-gear rental site already has dozens of keys in Google Cloud KMS. Its developer plans to make one more, hop over to the Claude Console and attach it to the packing-list assistant's workspace right away. A step is missing between those two.

For a customer-managed key (CMEK), the key Anthropic uses to encrypt an organization's data, Claude Platform expects this order: create the key in the organization's key management service, register it with Anthropic, and only then attach it. Creation and registration are covered by a separate setup guide for each supported service: one for AWS KMS, one for Google Cloud KMS, and one for Azure Key Vault. This developer follows the Google Cloud KMS guide.

With the key registered, an Organization Admin attaches it to the workspace on the Data retention page, under **Encryption key**. Attaching is permanent, so the right key has to be chosen.